A legal operations manager has a folder of supplier agreements and wants the same handful of fields pulled from each one into a grid. He has installed the `corporate-legal` plugin from Anthropic's `anthropics/claude-for-legal` repository and wonders what to type.

The skill he needs is `tabular-review`, and the explicit command is:

```
/corporate-legal:tabular-review
```

The skill's description also lists everyday requests that call for it. These include "tabular review", "review grid", "build a grid", "extract these fields from these contracts", "give me a spreadsheet of" and "batch review". Pointing at a folder of documents and asking to compare them is listed as a trigger too. The result is a table with a row per document, a column per data point, and a citation behind each cell.